A security lecturer preparing a class wondered why a company with its own attack-testing team would still hand a browser assistant to outside users before release. Anthropic addressed this in its August 25, 2025 post "Piloting Claude in Chrome," about a Chrome extension that lets Claude take actions in the browser for a user. Anthropic said internal testing can't replicate the full complexity of how people browse in the real world. It named three things that in-house tests miss: the specific requests people make, the websites they visit, and how malicious content appears in practice. The company added that malicious actors are constantly developing new forms of prompt injection attacks, which hide instructions in websites, emails, or documents to trick an AI into harmful actions without the user's knowledge.